**Claude Desktop asks for sign-in and has no inference provider**

On a device configured through a bootstrap server (a self-hosted HTTPS endpoint supplying each user's configuration), Claude Desktop may open with a sign-in prompt and no inference provider set. Two conditions lead there: the user hasn't signed in yet, or the request to the server failed and the app holds no cached response from this session. A device able to use its own inference connection avoids this outcome. Otherwise the app is running in its degraded state.